A developer at a bike rental company tried her prompt twice, once as a plain block and once with labeled parts. It held one instruction and one rental agreement, and Claude got both attempts right. She isn't sure what to try next.

The labels are XML tags, names in angle brackets that show Claude what each part of a prompt is on Claude Platform. When Claude doesn't mix up any parts in either the tagged or the untagged reply, the next step is a prompt whose parts are easier to confuse, such as two versions of the same document. She could include last season's agreement and this season's, send them without tags, and then send them again wrapped in `<old_agreement>` and `<new_agreement>` tags. She then checks whether Claude worked from the wrong version. Claude's replies vary, so one comparison remains only a start.